**Some of our Claude calls fail, others crawl, and my print statements aren't helping. Is there a better tool?**

*I'm fairly new to this. I'd also like to keep an eye on what we're spending in tokens.*

Try OpenTelemetry tracing, often shortened to OTel. Both the Claude API and the Anthropic SDK can emit it, and it traces Messages API requests, tool uses, and Managed Agents sessions. The traces help you debug failed or slow requests, and they let you track latency and token spend in the observability platform you already have.

You can set up SDK tracing, API tracing, or both. Claude Code can do the setup if you give it this prompt:

```text
Set up OpenTelemetry tracing with the Claude API and Anthropic SDK
```